**Which connector ships with the Bulk Edit Listings for Etsy plugin, and what address does it use?**

The connector is called Makebox, and it connects to mcp.makebox.ai. It comes as part of Bulk Edit Listings for Etsy, a plugin in the Claude marketplace that lets Etsy sellers change prices, tags, attributes such as category and colour, and shipping profiles on many listings at once. Makebox is the only connector the plugin lists. Alongside it, the plugin includes six skills, among them bulk-edit-prices and undo-bulk-edit.